**Allowing or denying file writes from validation code**

To deny an agent's tool call in the Claude Agent SDK for TypeScript, validation code returns `{ decision: 'block', stopReason: '...', continue: false }`; to let the call proceed, it returns `{ continue: true }`. That code is an async function resolving to `HookJSONOutput`, paired with a matcher such as `"Write|Edit|MultiEdit"` that names the tools concerned:

```typescript
hooks: {
  PreToolUse: [{
    matcher: "Write|Edit|MultiEdit",
    hooks: [async (input: any): Promise<HookJSONOutput> => {
      // Validation logic
      return { continue: true };
    }]
  }]
}
```

The whole structure is a `PreToolUse` hook, which acts before the tool executes.